**Rows of an exported in-app survey CSV**

A blank email address in an exported in-app survey CSV means that the address is no longer available, as happens when the respondent has left the organization. Besides the email column, every row, which stands for a single response, lists the answers, the time of submission, the product the member answered in, and the groups, department and cost center through which the member was invited. An organization admin downloads this file, and the Claude Compliance API logs the download at `GET /v1/compliance/activities` under the activity type `claude_survey_responses_exported`.